Analysts using an equity-research assistant keep threads open for days. The developer wants those threads to pick up a newer version of a server tool and a revised schema for a charting tool, but has been postponing the rollout because editing the request's tool list would throw away each thread's cached prompt.

A beta released on the Claude API on September 22, 2026 removes that trade-off. With the `inline-tools-2026-09-15` beta header, tools can be defined inside a mid-conversation system message, which is a system message placed partway through the conversation. A `tool_addition` block there carries the full definition. Three changes became possible without editing `tools` or invalidating the prompt cache: adding a tool, changing a tool's schema, and moving a server tool to a newer version.

The same header also covers adding and removing tools by reference.